A response with `stop_reason` of `end_turn` doesn't mean the work is over if a tool call's latest result still says `running`. Ending the turn is one of two ways Claude waits for a slow tool on the Messages API, and calling the declared `wait` tool is the other. Code that covers just one of them is incomplete. An async tool loop handles both and continues past an ended turn while a call remains in progress.